Picture a Keycloak realm for a self-hosted Claude Managed Agents deployment in which the mapper of every scope has been pointed at a different MCP server URL, and a test agent then calls a tool. Picture also a test user that has lost exactly one role, with the agent calling a tool that depends on it, a check that is run once per role. Both situations have the same passing outcome: the deployment log for the session shows `did not accept`.